Priya works on the train most mornings, and the connection drops in every tunnel. What bothered her was the pause afterward: her browser would be loading pages again while Claude Code sat waiting, sometimes for more than half a minute, before it tried its request once more.

Recovery from short network outages was improved in Claude Code 2.1.359, dated January 5, 2027. From that release, Claude Code retried within seconds of the network returning, where earlier the retry could come up to 40 seconds later. One condition came with the change: the release described the faster retry for the case without hooks set up. Priya has configured no hooks in Claude Code, so the improvement covers her. A colleague who has hooks set up falls outside that condition. Running `claude --version` shows which version is installed.